For Claude Fable 5.1, Anthropic's retirement commitment is worded as "not sooner than September 1, 2027." The date is a lower bound on retirement, so the model will not be retired before it, and it does not mean retirement is scheduled for that exact day. Claude Fable 5.1 is a legacy model on Claude Platform, released September 1, 2026, and Claude Fable 5.2 is the current Fable model that Anthropic suggests considering instead.